Passing an API key and an authentication token together raises `ValueError` on the `Anthropic` client in v2 of the Claude API Python SDK, as in `Anthropic(api_key=key, auth_token=token)`. That rule does not extend to the SDK's platform clients, which handle credentials by their own rules. One of them allows `api_key` and `auth_token` side by side, raises nothing, and puts the key on the request: `AnthropicAWS`.